A marketing coordinator attached a price list while chatting with Claude for PowerPoint, and the resulting slide looked wrong. Grace, the IT administrator, opens that turn's trace and finds no record of how the upload went among its child spans.

In the Claude for M365 custom OpenTelemetry collector (Claude Enterprise, or direct-provider deployments on Amazon Bedrock, Google Cloud Vertex AI, Microsoft Foundry or an LLM gateway), each uploaded file has one `file.upload` span, SpanKind `CLIENT`. It is emitted as its own root span, not under `agent.query`, the turn's root, so walking the turn's tree never reaches it.

Grace should match it to the turn by `session.id` and timestamp. The span is sent with either sign-in, but it carries `user.email` only with a Claude account or Claude for Government sign-in. An upload still in progress when the task pane closes or reloads is not sent.